A design studio runs a mix of machines. Two people use Macs, one keeps the older Windows version of Outlook, one has moved to the new one, and a freelancer reads mail in a browser. The office manager wants to know who among them can run Anthropic's email add-in.

Claude for Outlook works in Outlook on the web, in both new and classic Outlook on Windows, and in Outlook on Mac, which covers every setup in the studio. Two requirements apply. Outlook on Windows and Outlook on Mac need a Microsoft 365 subscription. On every client, including the web, the user's mailbox must be on Exchange Online. The manager should therefore confirm subscriptions for the four desktop users and check that all five mailboxes are on Exchange Online.